Late on a Friday, Ravi, a site reliability engineer, writes a script to report the rule that applies when an agent runs shell commands. He searches for a text field naming the rule and cannot find one.

None is documented. Ravi is using `anthropic_beta_bedrock_agent`, the data source in the public-beta Anthropic Terraform provider for a Managed Agents agent on Amazon Bedrock. Under `tools.agent_toolset_20260401.configs`, the `bash` tool has a `permission_policy`, the permission policy for tool execution. It consists of three read-only nested attributes: `always_allow`, `always_ask` and `auto`. The documentation lists no fields inside them, so the paths end at those names. His script has to work with these three attributes instead of a string value.

```text
tools.agent_toolset_20260401.configs.bash.permission_policy.always_allow
tools.agent_toolset_20260401.configs.bash.permission_policy.always_ask
tools.agent_toolset_20260401.configs.bash.permission_policy.auto
```